Self-correction can fall away when a system prompt tells Claude Fable 5.2 to consider past replies settled and think only about the new message. At `high` effort, Anthropic measured less thinking on follow-ups and a sharp drop in how often the model noted faults in what it had said before. The instructions responsible are the "treat that answer as done" lines from the Claude Opus 5.5 prompting guide. Applications that want earlier answers revisited should not include them, and any other application should verify in testing that mistakes still get flagged before adding them.